**I cloned claude-quickstarts and there's no `agents/` folder under `managed-agents/mcp-server-typescript`. I'm guessing that's intentional, and nothing is missing from my checkout?**

Your checkout is fine. The MCP server (TypeScript) × Claude Managed Agents quickstart creates no agents, so it has no `agents/` directory. It works with the agents already in your workspace. One resource does have to be created: the quickstart needs a single environment, made once from `environment.yaml`. The command for creating it appears in two places, inside `environment.yaml` itself and in the project's `README.md`.